Every quarter, an operations lead at a logistics firm sends a survey asking colleagues which outside tools they have hooked up to their Claude conversations. Half the staff never answer, and her spreadsheet is stale within a week.

The Claude Compliance API activity feed, at GET `/v1/compliance/activities`, can replace the survey. A sync source is a connection that syncs external content into Claude chats, and connecting one produces a `claude_chat_sync_source_created` activity:

```
GET /v1/compliance/activities?activity_types[]=claude_chat_sync_source_created
```

Three fields describe the connection. `claude_chat_sync_source_id` is the tagged ID of the chat-scoped sync source that was created. `provider` names the external service behind it. `resource_descriptor` is a short identifier for the connected resource. That last field is optional and can be null, so her spreadsheet needs to allow an empty cell there.